Anyone checking which address the Whatagraph Marketing plugin for Claude connects to will find mcp.whatagraph.com on its Claude marketplace listing. The plugin offers marketing playbooks on a user's Whatagraph data for Google Ads, Meta, GA4, LinkedIn, TikTok and more. The included component that makes the connection to that address is the connector named Whatagraph.